A consultant taking over Claude administration for a manufacturing client asks a basic question on day one: where do all these plugins actually live? Plugins live in plugin marketplaces, and the Claude API's beta List Plugin Marketplaces endpoint lists them:

```
GET /v1/organizations/plugin_marketplaces
```

The results include two kinds of marketplace, the organization's own and its members' personal ones, so the consultant sees the company's marketplaces together with those of individual employees. They are ordered newest first. This call lists the marketplaces themselves. To see the Plugins created under the organization, in either kind of marketplace, he uses `GET /v1/organizations/plugins`, and to retrieve one marketplace by ID he uses `GET /v1/organizations/plugin_marketplaces/{marketplace_id}`.